To deactivate a Claude for Government account that the directory doesn't manage, or to bring one back, an administrator opens the menu on that account's card on the **Users** page. Release 2026.11.24.1 added the two commands for this purpose to that menu, labeled **Deactivate** and **Reactivate**.